Hundreds of independent gyms subscribe to the same class-scheduling product, and its developer has been keeping their uploaded documents apart by putting a gym name at the start of each filename. In Claude's Files API, names don't isolate anything: any API key with access to a workspace can access all its files. The workspace is the isolation boundary, so a multitenant application should create a separate workspace for each tenant. That gives each gym's data hard isolation from every other gym's.

An organization can have up to 1,000 workspaces by default; a vendor expecting more tenants contacts its account team. On Claude Platform on AWS and Claude Models on Google Cloud (Anthropic managed), cloud IAM controls workspace access, and workspaces in one Google Cloud project don't limit who can read, use, or manage their resources.